Being able to see the All activity view under Analytics is the test for whether someone on Claude's Enterprise plan can ask Claude about organizational usage in a chat. Anyone who can see that view has access. The feature is on by default and sits on Claude's Analytics page, where it is called Analytics Chat.